**Missing rows with no error after a model-name typo**

A misspelled model name used to fail loudly for Claude Enterprise organizations, since the legacy usage and cost reports rejected it with status 400. On `/v1/organizations/analytics/usage` and `/v1/organizations/analytics/cost`, the endpoints of the beta Usage and Cost Analytics API, the unknown name contributes no matches and is not treated as an error. When expected rows for a model are absent, check the spelling of each value in the `models[]` filter.